Four layers make up the recommended structure for an iOS app that uses the Zoom Meeting SDK. At the top is the app itself, written in UIKit or SwiftUI. A layer for meeting orchestration follows it, then a layer that adapts the SDK, and last a backend service that handles signatures and tokens. This layer model comes from the iOS architecture guide of the Meeting SDK skill in the Zoom plugin, a partner-built plugin for Claude found in the anthropics/knowledge-work-plugins repository.